**Q: I'm new to this. If I install the Zoom plugin for Claude, what can an agent actually get from Zoom through its main MCP connection?**

The partner-built Zoom plugin, found in the GitHub repository anthropics/knowledge-work-plugins, bundles Zoom's hosted MCP (Model Context Protocol) server at `mcp-us.zoom.us`. According to the plugin's `zoom-mcp` skill, that server gives AI agents three kinds of access:

- semantic meeting search
- meeting-linked asset retrieval
- recording resource retrieval

Zoom hosts this server, and the plugin ships the connector definition that points Claude at it. Zoom Docs are not part of this server's job in the plugin; they go through a separate bundled server, `zoom-docs-mcp`, at `mcp.zoom.us`.